**Releasing validate-plugins: a plain `vX.Y.Z` tag is the convention, right?**

Not quite. In anthropics/claude-plugins-community, a release of the validate-plugins GitHub Action (the CI validator for Claude plugin marketplace repositories) gets a tag prefixed with the action's name: `validate-plugins/vX.Y.Z`. It is an annotated tag, created with `git tag -a` and given a message with `-m`. The action's RELEASING.md file gives this command:

```
git tag -a validate-plugins/vX.Y.Z -m "..." <SHA> && git push origin --tags
```

Here `<SHA>` is the merge commit on `main`, which you note beforehand with `git rev-parse HEAD`. The second half of the command pushes the tags to `origin` once the tag has been created.